The changelog writer that a developer built on the Claude API describes internal refactors as if they were user-facing features. Correcting that takes edits to the prompt's introduction, to an example and to the closing checklist, and she wonders whether that means three eval rounds.

It means one. Eval hill-climbing changes the app once per round and reruns the eval, and a change is counted by its hypothesis about why cases fail, not by how many places it touches. Her hypothesis is single: the app does not separate internal work from user-visible work. The analyzer subagent delivers such a fix as one unified diff in which every hunk must serve that behavior.

After the run, the patch is kept whole or reverted whole. A hunk about date formatting would belong to another hypothesis and stays out.